**How to Turn a Claude Conversation into a Shared Jetpost Doc**

Jetpost, a plugin in the Claude marketplace, acts as a shared inbox for a user, their team and their AI. These steps follow the features that its listing describes.

1. **Make the doc.** Have Claude turn the conversation into a formatted doc through Jetpost. The doc can contain tables, checklists and collapsible sections.

2. **Open it to other people.** Share the doc with a link, or invite people to comment on it. To deliver a plan to colleagues, you can use the listing's sample prompt "Send this plan to my team on Jetpost."

3. **Email readers who have no account.** Any note can be shared by email with anyone, including people who aren't on Jetpost yet. Clients, partners and new hires can therefore read it without an account. The listing shows this with the prompt "Email this summary to sarah@company.com."

4. **Let teammates respond.** Replies, comments and edits from teammates all go into the same note.

5. **Bring the feedback back to Claude.** Claude can read the replies and pick up where the thread left off. The listing's sample question for this is "What did my team say about the launch note?"

If the work will continue in a different assistant, the listing offers one more prompt to try: "Save what we decided today so I can pick it up in ChatGPT."